A mobile developer lets Claude try a risky refactor in a separate checkout of her repository, then asks it to clean up. She clicks through approvals quickly and worries she might one day approve deleting a checkout that still holds changes she wanted.

That separate checkout is a git worktree, and the safeguard lives in the permission prompts of the Claude Code extension for VS Code, the cards where she approves or refuses Claude's actions. Claude Code 2.1.336 (December 3, 2026) improved those prompts to give a warning before a worktree removal discards work.

When a removal prompt carries that warning, she can refuse it and look at the worktree first. To get the warning she needs the VS Code extension at 2.1.336 or later.